Before asking Claude about tides, Hannah, a sailing instructor, started scanning textbook chapters and gathering PDFs. She assumed that a picture tailored to her confusion would require background material.

She can skip that step. An inline visual, meaning a diagram, chart or interactive piece that Claude builds inside its chat answer, needs no file uploads, because the prompt carries the context. Two things in the prompt do the work. Stating what she already knows tells Claude where not to start. Naming what isn't clicking tells Claude what to build the visual around.

Her message could read: "I know the moon's gravity causes tides and that we get two high tides a day. I don't understand why there's a bulge on the side facing away from the moon. Help me understand with an interactive visualization." The first sentence sets the starting point and the second sets the target.